**Q: Our sign-in script already fetches an Entra access token. Can Claude Code use that for Microsoft Foundry instead of authenticating on its own?**

It can, and bearer token authentication exists for this case: another process, such as a host application or a sign-in script, has already obtained an access token for you. Set `ANTHROPIC_FOUNDRY_AUTH_TOKEN` to a token that Microsoft Entra ID issued for your Microsoft Foundry resource.

Bash or Zsh:

```bash
export ANTHROPIC_FOUNDRY_AUTH_TOKEN=your-entra-access-token
```

PowerShell:

```powershell
$env:ANTHROPIC_FOUNDRY_AUTH_TOKEN = "your-entra-access-token"
```

Claude Code then sends that value on every request as the `Authorization: Bearer` header.